**From a thread reply to a parsed object in Python and TypeScript**

An invoice extraction job wants fields it can use directly, not text it still has to decode. If the job runs on Claude's beta message threads (header `message-threads-2026-08-12`) through the Python or TypeScript SDK helper, two steps get it there. First, state the output format while creating the helper, since that choice stays fixed for all later turns. Second, use the helper's parsing method, which has the same name in both languages:

```typescript
thread.parse(...)
```